CapabilityStatement is the FHIR resource returned by the `/metadata` endpoint, according to the resource examples reference of the `fhir-developer` skill in Anthropic's Claude for Healthcare plugin. The skill's sample uses `kind` `instance`, `fhirVersion` `4.0.1` and `format` `["json"]`. Its `rest` entry has `mode` `server` and lists a Patient resource with five `interaction` codes and three `searchParam` entries:

```json
"resource": [{
  "type": "Patient",
  "interaction": [{"code": "read"}, {"code": "create"}, {"code": "update"}, {"code": "delete"}, {"code": "search-type"}],
  "searchParam": [
    {"name": "name", "type": "string"},
    {"name": "identifier", "type": "token"},
    {"name": "birthdate", "type": "date"}
  ]
}]
```